Under server-side fallback, a beta on the Claude API and on Claude Models on Google Cloud (Anthropic managed), a streamed reply can change models before it ends. If a safety classifier refuses a request that carries the `fallbacks` field partway through the stream, a fallback model can take over from there. The application can go on rendering text as it arrives and can mark where the second model begins. Each attempt's `max_tokens` caps only that attempt's output, so the total across the whole stream can be higher than that value.